**Annotated PowerShell session: issuing the server certificate for an MCP tunnel proxy**

This session covers part of the MCP tunnels quickstart on Windows. MCP tunnels, in research preview on Claude Platform, let Claude call a private MCP server. The session assumes OpenSSL 1.1.1 or later, which on Windows is installed separately with the `openssl` binary on the `PATH`. The quickstart also needs Docker and Docker Compose on a machine with outbound internet access, plus a Claude Console role that can manage MCP tunnels. The certificate authority (CA) files `data/ca.crt` and `data/ca.key` already exist.

```powershell
$env:TUNNEL_DOMAIN = "YOUR_TUNNEL_DOMAIN_HERE"
$env:TUNNEL_TOKEN  = "eyJ..."
```

Both values come from the tunnel's page in the Console. The token is set here because the Compose file lists `TUNNEL_TOKEN` under `environment` for `cloudflared` without a value. On macOS or Linux the line is `export TUNNEL_TOKEN='eyJ...'`.

```powershell
@"
subjectAltName = DNS:$env:TUNNEL_DOMAIN,DNS:*.$env:TUNNEL_DOMAIN
authorityKeyIdentifier = keyid,issuer
extendedKeyUsage = serverAuth
"@ | Set-Content -NoNewline -Encoding ascii -Path data/tls.ext
```

These three lines form the extension file, and the first names the domain and its wildcard. Piping a here-string to `Set-Content -NoNewline -Encoding ascii` is also how `hello_server.py`, the sample server, gets written. Bash uses `cat` heredocs.

```powershell
openssl req -newkey rsa:2048 -nodes `
  -keyout data/tls.key -out data/server.csr `
  -subj "/CN=$env:TUNNEL_DOMAIN"
openssl x509 -req -in data/server.csr `
  -CA data/ca.crt -CAkey data/ca.key -CAcreateserial `
  -out data/tls.crt -days 90 -extfile data/tls.ext
```

The first command makes an RSA 2048 key and a certificate signing request (CSR) whose CN is the tunnel domain. The second signs it for 90 days, while the CA lasts 3650. The bash version stores the CSR at `/tmp/server.csr` and finishes with `chmod 644 data/tls.key`.